**Q: If I add scan-plugins to our marketplace CI, any plugin that fails the policy review turns the build red, right?**

Not unless you ask for that. The scan-plugins GitHub Action from anthropics/claude-plugins-community, which has Claude review changed external marketplace entries for policy and safety, is non-blocking by default. Its findings show up as `::warning` annotations and in a step-summary table, and they don't fail the job. To make it block, set `fail-on-findings` to true. With that setting, two things fail the job: a policy failure, and an entry that could not be reviewed at all.

```yaml
      - uses: anthropics/claude-plugins-community/.github/actions/scan-plugins@<PINNED-SHA>
        with:
          anthropic-api-key: ${{ secrets.ANTHROPIC_API_KEY }}
          fail-on-findings: "true"
```